# Helper-Column Formulas Compared with In-Place Overwrites in clean-data-xls

The clean-data-xls skill, part of the financial-analysis plugin in Anthropic's anthropics/financial-services repository, gives Claude two ways to deliver cleaned spreadsheet data and ranks one above the other.

| | Helper-column formula | In-place overwrite |
|---|---|---|
| What is written | A formula in a column adjacent to the original | A computed value that replaces the original |
| Standing | Preferred | An exception |
| Condition | The cleaned output can be expressed as a formula | The user explicitly asks for it, or no sensible formula equivalent exists |

The skill's reason for the preference is that a formula keeps the transformation "transparent and auditable". It contrasts this with computing the result in Python and overwriting the original. Its four sample formulas are:

```
=TRIM(A2)
=VALUE(SUBSTITUTE(B2,"$",""))
=UPPER(C2)
=DATEVALUE(D2)
```

Encoding repair is the skill's example of a fix with no sensible formula equivalent. Its encoding category covers non-printing characters and mojibake, which is garbled text such as `Ã©` or `â€™`. A separate category covers the spreadsheet error values `#REF!`, `#N/A`, `#VALUE!` and `#DIV/0!`.

The tooling depends on the environment. With a standalone .xlsx file, Claude is told to work in Python with openpyxl. Running inside Excel as an Office Add-in, it is told to call Office JS directly through `Excel.run(async (context) => {...})`, to read with `range.values`, and to write helper formulas with `range.formulas = [["=TRIM(A2)"]]`. The skill states that the decision between in-place changes and helper columns still applies when working in Excel.